Volunteers at a food bank are retirees, students and neighbors who sign up for shifts as individuals. The developer of the shift roster wants them to log in with their Claude accounts, but wonders whether each must first belong to some team or company in Claude.

They usually don't. Signing in with Claude, a Beta Service on Claude Platform, doesn't require the user to have a Claude organization when the app asks only for the basic details: an identifier for the account, the email address and the name. A roster that requests nothing more fits that condition.

One exception changes the answer. If the app is limited to the developer's own organization, the exemption doesn't apply. The developer's side is a different matter: building the feature takes a Claude Console organization on the first-party Claude API (`api.anthropic.com`).